**The five-step prompt evaluation workflow**

The prompt evaluation workflow, often shortened to "eval" workflow, is taught in the Claude Academy course "Claude with Google Cloud's Vertex AI". In its typical form it has five steps:

1. Draft a prompt.
2. Create an evaluation dataset of sample inputs.
3. Feed the completed prompts through Claude.
4. Feed Claude's responses through a grader, which scores them.
5. Change the prompt and repeat.

The last step sends the revised prompt back through the same process, so that each version of the prompt receives its own score.